# How to Report a Missed Quarterly Estimated Tax Payment with the tax-season-organizer Skill

The tax-season-organizer skill belongs to Anthropic's small-business plugin, published in the GitHub repository anthropics/knowledge-work-plugins. It produces quarterly estimated tax calculations for business owners, and it sets a fixed procedure for the case where a due date has passed with nothing paid against it.

**Start by refusing the quiet fix.** The skill tells Claude never to fold a missed quarter silently into the quarters that remain. The reason it gives is timing: a late payment accrues interest and penalty from its own due date, not from the next scheduled one.

The skill then has Claude work through three parts.

1. **Name what was missed.** Claude is to state the amount and the date rather than offer a vague warning. The skill's model wording is: "Q2 was due June 16 and I don't see a payment against it."
2. **Separate the catch-up from the going-forward number.** One line shows what is late, and a second line shows the next scheduled payment. The owner faces two decisions, so the skill asks for two figures.
3. **Send the penalty question to the accountant.** According to the skill's `calculation-assumptions.md` reference, underpayment penalty and interest are computed per quarter on Form 2210 and depend on prior-year figures that the skill does not have. Claude is instructed to flag that a penalty applies and never to estimate its amount.

The June 16 date in the model wording is the 2025 due date for Q2. The skill notes that due dates shift by a day or two each year, so the current year's dates should be confirmed. The plugin states that it does not provide tax advice and that its outputs should be reviewed by the owner and, where appropriate, a qualified professional.